**Q: Our agent bumps effort up midway through a conversation, and the Claude API now rejects that because we turned thinking off. What are my options?**

You have two. The first is to remove the per-message effort change, the one that sets a new `output_config.effort` level partway through the conversation. Effort then stays at its current level and thinking can remain off.

The second is to use adaptive thinking, which the error message calls "enable thinking". Leave `thinking` out of the request, or send this field:

```json
{
  "thinking": {"type": "adaptive"}
}
```

The 400 `invalid_request_error` says that "effort cannot change when thinking is disabled on this model". That wording includes `"between_tools"`, the value Claude Sonnet 5.5 takes to turn thinking off, along with `"disabled"`, so the same two fixes hold for either type.